**Click-by-click steps to send to our primary owner**

*Our Claude Enterprise primary owner isn't technical. What instructions should I give her so that I get a key for the Claude Enterprise Analytics API?*

She has to do this herself, because only the primary owner can enable the API and create the key. Send her this list:

1. Sign in to claude.ai and open **API** under **Organization settings** (https://claude.ai/admin-settings/api-access).
2. Switch on the **Analytics API** toggle.
3. In the **Keys** section, click **Create key**.
4. Give the key a name and select the `read:analytics` scope.
5. Click **Create**.
6. Copy the secret that appears and store it in your secrets manager.

The result is called an Analytics API key, and it is what you pass when calling the Claude Enterprise Analytics API.